**Switching display style for a single demo**

Before recording a tutorial, an instructor named Abel edits his Claude Code settings file to get the classic terminal look, and afterward edits it back. Sometimes he forgets the second edit.

Environment variables make the edits unnecessary. For one session they take precedence over the `tui` setting, the key that chooses between the `"fullscreen"` alt-screen renderer and the `"default"` classic main-screen renderer:

- `CLAUDE_CODE_NO_FLICKER=1` turns the fullscreen renderer on.
- `CLAUDE_CODE_NO_FLICKER=0` turns it off.
- `CLAUDE_CODE_DISABLE_ALTERNATE_SCREEN=1` also turns it off.

Abel leaves `"tui": "fullscreen"` in his settings file and sets `CLAUDE_CODE_NO_FLICKER=0` for the recording session. If both variables are set, Claude Code turns fullscreen off. That means `CLAUDE_CODE_NO_FLICKER=1` won't bring fullscreen back while `CLAUDE_CODE_DISABLE_ALTERNATE_SCREEN=1` is still in his environment.